**Bare MCP tool errors**

A bare error from an MCP (Model Context Protocol) tool, such as `Error executing tool book_room`, reports that a call failed and nothing more. It leaves Claude guessing among causes that each call for a different next step: the room ID might be wrong, the room might already be booked, or the booking API might be down. A message that names the problem and the next step removes the guesswork. Told that no room has the ID 612 and that `find_available_rooms` lists IDs, Claude can look up the correct ID and call `book_room` again.